**Why the top-level effort value touches the cache**

`output_config.effort`, when set at the top level of a Claude Messages API request, covers that request as a whole. It also shapes the rendered prompt. As a consequence, a request whose top-level value differs from the one before it can invalidate prefixes cached during earlier turns. In this Python call, `history` holds the conversation so far, and earlier requests used `medium`:

```python
response = client.messages.create(
    model="claude-opus-5-6",
    max_tokens=4096,
    messages=history,
    output_config={"effort": "high"},  # changed value: can invalidate cached prefixes
)
```